When your application sends an event to a Managed Agents session, that outgoing request can be recorded as an OpenTelemetry span in your observability platform, and so can the other requests your code makes through the SDK. The Anthropic SDK is what emits these spans, through its SDK tracing feature. For Managed Agents it is offered on three platforms, for any model: Claude Models on Google Cloud (Anthropic managed), Claude Platform on AWS, and the Claude API.